**Decision guide: equipping an `anthropic_beta_agent` with skills and tool permissions**

A Claude Managed Agents agent written as an `anthropic_beta_agent` resource in the Anthropic Terraform provider (public beta) gets its abilities partly from the `skills` and `tools` lists. These questions lead to the right attribute.

*Is the skill Anthropic's or a custom one?* Write an `anthropic` block for the former and a `custom` block for the latter; a `skills` entry can be either. Both blocks have the same two optional string attributes, `skill_id` and `version`.

*What goes in `skill_id`?* For an Anthropic skill, supply its identifier, such as "xlsx". For a custom skill, supply its tagged ID, a value of the form "skill_01XJ5...".

*Should the skill version be pinned?* Set `version` to pin one. If it is omitted, the default is the latest version. Taking an existing `version` out of the configuration leaves the current value in place, but a later edit to the list entry, or a move, can reset it. Keep `version` written out when a specific version matters.

*Does one tool need its own settings?* Add a block to `tools.agent_toolset_20260401.configs`, the list of per-tool overrides. The tools that accept one are `read`, `write`, `edit`, `glob`, `grep`, `bash`, `web_search` and `web_fetch`.

*Should calls be confirmed?* The `bash` and `edit` blocks each take an optional `permission_policy`, which controls whether tool calls are auto-approved or require confirmation. Its options are `always_allow`, `always_ask` and `auto`.

```terraform
skills = [{ anthropic = { skill_id = "xlsx" } }]
tools = [{
  agent_toolset_20260401 = {
    configs = [{ edit = { permission_policy = { always_ask = {} } } }]
  }
}]
```